# Design note: cleaning up beta headers in a Managed Agents project

**Context.** Our project uses Claude Managed Agents through an Anthropic SDK, with a few shell scripts that run `ant`, Anthropic's CLI. Over time it collected hand-written beta headers, the dated labels that enable beta features on the Claude API. This note records which ones we drop and which we keep.

**Drop `files-api-2025-04-14` and `skills-2025-10-02`.** The Files API and the Skills API are no longer in beta and require no beta header. Nothing forces an immediate removal, because requests that send these values continue to work. They do receive the old beta response shapes, though, so any code that parses Files or Skills responses should be checked in the same change that removes the headers.

**Drop hand-set headers on SDK calls to Managed Agents.** Managed Agents itself remains in beta, and the SDK sets the required header on those calls without our help.

**Keep the flag in the session file script.** One script lists the files of a single session (one run of an agent), whose ID is in `SESSION_ID`:

```bash
ant beta:files list --scope-id "$SESSION_ID" --beta managed-agents-2026-04-01
```

The `--beta managed-agents-2026-04-01` flag looks like a leftover, since the command lists files and the Files API needs no header. It is required here, because filtering by scope ID depends on the Managed Agents beta. A search-and-delete pass over `--beta` flags must skip this line, and SDK calls to `client.beta.files.list` that filter by `scope_id` keep their explicit `betas` entry for the same reason.